The session scratchpad, Claude Code's per-session directory for Claude's temporary files, exists only when three conditions all hold:

* You're signed in with a claude.ai account rather than an API key.
* The session uses the Anthropic API, not Amazon Bedrock, Google Cloud's Agent Platform or Microsoft Foundry.
* The `enableArtifact` setting isn't set to `false`.

If any one of these fails, the session has no scratchpad.